**Research as the first step in an AI policy prompt**

Research is the capability that the example prompt in Claude Academy's "Generate an AI policy" use case invokes first. The user asks Claude to "use Research to find examples of AI policies from other nonprofits," particularly ones serving vulnerable populations or working with youth. The stated aim is to understand which governance frameworks are emerging in the sector and which specific protections other organizations are implementing. The request for the policy itself follows later in the same prompt.